**Q: I'm on the sales team and mostly live in Productive's CRM. Does the Claude connector reach that part, or is it aimed at project managers?**

It reaches the sales side too. Sales CRM is one of the capability areas named on Productive's Claude marketplace listing, which says the connector can access and update your deals pipeline, companies, contacts and proposals. Both verbs matter: Claude can retrieve those records and can also change them. You could, for example, ask about the deals in your pipeline or have a contact updated from the chat. According to the listing, all of this runs on your live Productive data with the permissions you already have in the app.